**Q: We're a small design studio, four of us, and honestly we just want the basic seat on Claude's team subscription. What would we each pay, and does committing for a year save anything?**

The basic option on the Claude Team plan is called a Standard seat. It costs $25 per member per month when billed monthly, or $20 per member per month when billed annually, so the yearly commitment does lower the per-member rate. Those figures are for US customers and leave out applicable taxes. Outside the US, the price, the currency and the way tax is handled vary by region. Anthropic can also change prices and plans at its discretion, so check claude.ai/upgrade for the current pricing in your location.